**Can I read a long cloud session backwards, newest message first, and how big can each page be? This is the Claude Compliance API.**

Pass `order=desc`; without it, the remote session messages endpoint (Claude Enterprise organizations only) starts from the oldest message. `limit` defaults to 100 and goes up to 1,000.

```bash
curl --fail-with-body -sS -G \
  "https://api.anthropic.com/v1/compliance/apps/sessions/remote/cse_01WpQrStUvXyZaBcDeFgHjK6/messages" \
  -H "x-api-key: $ANTHROPIC_COMPLIANCE_ACCESS_KEY" \
  -H "anthropic-version: 2026-10-21" \
  --data-urlencode "order=desc" \
  --data-urlencode "limit=1000"
```

Pagination follows the `page`/`next_page` scheme that the remote session list endpoint uses. Don't treat a short page as the last one. The response has a size limit, so a page can close with fewer messages than `limit` while more remain. Only a `null` `next_page` marks the end of the transcript.